**Finance asked me for every per-token rate on Claude Mythos 5.1, cheapest to most expensive. Also, what's "MTok"?**

MTok means one million tokens. In ascending order, Claude Mythos 5.1 charges:

| Item | Price per MTok |
| :-- | :-- |
| Cache read | $0.25 |
| Input | $10 |
| 5-minute cache write | $12.50 |
| 1-hour cache write | $20 |
| Output | $50 |

The three cache rows belong to prompt caching. Both kinds of cache write cost more than ordinary input, while a cache read costs 2.5% of the input price on this model. Other Claude models use other cache read percentages. Output is the most expensive item, at five times the input rate. Claude Mythos 5.1 is available only to organizations verified through Anthropic's verification programs.